# Worked example: an unattended Fable session in Claude Code

Priya is signed in to Claude Code with `/login`, on a seat where Fable usage bills to usage credits instead of her plan's included limits. She starts a long refactor on Fable in an interactive terminal session, connects Remote Control so she can follow it from another device, and walks away.

Mid-session, Claude Code shows its Fable usage-credits consent prompt. In a plain terminal session the prompt would wait until she answered. Because Remote Control is connected, it can close at the `dialogExpiry` deadline, five minutes by default. The same deadline can apply to split-pane teammate sessions, background sessions and sessions in an Agent SDK application such as VS Code.

Priya misses the deadline. Claude Code ends the turn without sending the request, and the session keeps its model. She sends another message on Fable and the prompt reappears. Had she typed a message while the prompt was still open, the turn could have ended in just the same way.

This time she answers on her device, which her Claude Code version allows because it is v2.1.323 or later. That answer lasts for this session alone. The next morning she sees the prompt at the terminal and continues on Fable there, and Claude Code saves that choice for later sessions. Answering in VS Code while signed in with `/login` would have been saved too.

If she had run the job with `-p`, or in an Agent SDK application that doesn't show the prompt, Claude Code would not have asked. The Fable requests would have been billed to usage credits without consent.